`client.beta.agents.update` (Python and TypeScript SDKs; `client.Beta.Agents.Update` in Go) calls UpdateAgent, `POST /v1/agents/{agent_id}`, in the Claude Managed Agents beta, and it does not require a `version`. Left out, the update is unconditional: no version comparison guards it, and the last write wins. Supplying `version` (1 or higher) is the alternative, which turns on optimistic concurrency and returns 409 if the number does not match.